In the research-agent demo of Anthropic's anthropics/claude-agent-sdk-demos repository, Researcher subagents save their findings to `files/research_notes/`. Turning all of those notes into an executive summary is the job of a slash command whose frontmatter description reads "Summarize all current research findings". That command is `/summarize`, and the file that defines it is `research-agent/.claude/commands/summarize.md`.